A team that wants guaranteed capacity on the Claude API today should get in touch with Anthropic's sales team, because the capacity commitments behind Priority Tier are no longer available to buy. Commitments purchased earlier still work, and the organizations holding them retain Priority Tier access through their contract end date. Priority Tier is one of the Claude API's service tiers, a feature that Anthropic labels legacy.